**Relaunch to update in the Claude Desktop sidebar**

**Relaunch to update** is a sidebar item in Claude Desktop that moves a person to a newer version already installed on the device. It applies to third-party (3P) deployments where `disableAutoUpdates`, the key that stops automatic updates, is set and the organization installs versions with its own tools. Such an install can land while the app is open. The open app then finds the newer version and shows **Relaunch to update**. On Linux, it appears after `apt` installs the newer version, and on Windows it appears for installs from the `.msix` package.